A developer who wants to see Claude's computer use working end to end needs four pieces: a containerized environment, code implementing the tools, a loop that calls the Claude API and executes those tools, and a web interface for all three. These come together in one example, where a Dockerfile supplies the container and `loop.py` supplies the agent loop. It is on GitHub in `anthropics/claude-quickstarts`, under `computer-use-demo`, and is known as the computer use reference implementation.